**Radio Script: Three Minutes on How Models Like Claude Are Trained**

HOST: Here is a game for listeners. I say "She opened the oven and took out the," and you supply what follows. Bread, perhaps, or pie.

You have just done the task that an autoregressive language model learns. Claude's underlying model is of that kind. In the first stage of training, called pretraining, such a model works through a large body of unlabeled text and learns to predict the next word from the text that came earlier in the document.

Now, skill at that game is not the same as taking direction. A model that has only been pretrained is not inherently good at answering questions or following instructions. Getting the behavior you want out of it often takes deep skill in prompt engineering, the craft of wording the input.

So there are later stages. Fine-tuning and RLHF, short for reinforcement learning from human feedback, take the pretrained model and refine it, making it more useful over a broad range of tasks. Keep the order in mind: pretraining is the initial step, and the other two build on its result.

Let's stay with fine-tuning for a moment. It means giving a pretrained model further training on additional data. The model then starts to mirror the patterns and characteristics of that dataset. Someone wanting a language model suited to one field, one job or one style of writing can find it useful for exactly that reason.

The same mimicry is why care is needed. Whoever fine-tunes has to weigh what is in the data and how it could affect the model's performance and its biases.

And a practical note for developers tuning in: the Claude API does not currently offer fine-tuning, so ask your Anthropic contact if it interests you.